A bicycle retailer has a refunds agent on self-hosted Claude Managed Agents that can write to the order system through an MCP server. The developer plans to connect it to a staff chat channel so that anyone in the shop can send it a message, including seasonal workers who have no order system login.

The agent gets its OAuth access token through workload authorization grants, a beta feature. A grant is a short-lived JWT that identifies the agent, not a user. Whoever can start or message an agent's sessions uses that agent's access, so every person in the chat channel would be using the refunds agent's write access.

Before connecting the channel, the developer decides who may start or message this agent's sessions and compares that group with what the agent can do. For a wide audience, the retailer can have the authorization server allow a narrower scope.